**Finding configuration issues and saving settings after 2.1.183**

To see configuration issues in Claude Code 2.1.183, a user runs `/doctor` or uses `--debug`, because the startup screen no longer prints a "setup issues" line beneath the logo. Saving changed settings also works differently in that version: pressing Esc keeps the changes and closes the menu instead of reverting them, and either Enter or Space changes whichever setting is selected. Those key bindings apply to the `/config` command.